Suppose Claude's web search in the Claude API should return results from `docs.example.com` but not from `api.example.com` or `example.com`. Listing just `docs.example.com` achieves that, because a named subdomain restricts the match to itself. Listing `example.com` would be wider, since a domain brings in its subdomains with no extra entry. Either value is written bare, with no `http://` or `https://` prefix. These rules govern both server tool filter fields, `allowed_domains` and `blocked_domains`.